While preparing a unit on local history, a high school teacher named Priya browses add-ons for Claude that are open to the public. She notices that they carry a one-word tag and that the tag isn't always the same. She wants to know which tags she should expect to see as she compares them.

There are two. On Claude's Plugins page, public plugins are labeled Verified or Community. The labels are part of the page that replaced the separate Skills, Connectors, and Plugins tabs, as announced in Anthropic's Claude changelog. To see them, Priya selects Plugins in Claude's sidebar. Her own plugins come first in the list, and each public plugin she looks at shows whether it is Verified or Community. The page is available on the Free, Pro, Max, and Ultra plans.